**How does an MCP events server find out that a subscriber has gone away? I figured clients always send some kind of unsubscribe message.**

They don't always, and the signal depends on the delivery mode. SEP-3415 (MCP Events Extension, created 2026-10-05) describes the timing of `on_unsubscribe`, the hook that tears down an upstream listener, in its non-normative SDK guidance. With push delivery, the hook fires when the stream closes. With webhook delivery, it fires when the client calls `events/unsubscribe` or when the subscription's TTL lapses. Poll delivery has no explicit end-of-life signal at all: the client stops calling `events/poll`, and the server never sees a goodbye. For that reason the SDK treats poll subscriptions as leased and fires `on_unsubscribe` when the lease expires without renewal.